Your configuration records the model you intended to test, which is not proof of the model that answered. If the server silently swapped in another one, no comparison between versions of a Claude-powered app on the eval would be valid. `/claude-api hillclimb`, the workflow that iterates on an app against a fixed eval, rules this out before the first round by sending one smoke case and inspecting what comes back. The value to read is the response's `model` field.